Product captions for an online thrift store are one-liners, so the developer added a "skip reasoning" toggle and a slider that caps reasoning length. Since the TypeScript service switched to Claude Sonnet 5.6, either control makes the request fail with a 400 error.

The cause is the Claude API's `thinking` parameter. Claude Opus 5.6, Claude Sonnet 5.6 and Claude Opus 5.5 accept adaptive thinking and nothing else. The toggle sends `disabled` and the slider sends `budget_tokens`, and each of those returns a 400 on these three models.

Both controls have to go for these models. The request can state the mode explicitly:

```typescript
thinking: { type: "adaptive" }
```

It can also drop `thinking` altogether, because Opus 5 and later and Sonnet 5 and later fall back to adaptive when the parameter is absent. The form `thinking: {type: "enabled", budget_tokens: N}` belongs to older models.